`inferenceIdpOidc` is an object key in Claude Desktop on third-party (3P), available since version 2.7032.0, that describes your organization's OpenID Connect (OIDC) identity provider. The app uses it when `inferenceCredentialKind` is `external-idp`. The redirect URI for the flow chosen in `inferenceIdpAuthFlow` must be registered with the provider. After sign-in, the app sends the user's token as the Bearer credential to your gateway, proxy, or server. That endpoint must check the token's audience (`aud`), because otherwise it accepts any token from your tenant.